**Q: I'm looking for `withRawResponse()` in the Claude API PHP SDK so I can see the HTTP response for a message. Where is it?**

The PHP SDK has no `withRawResponse()`. Go through the `->raw` property instead, whose methods return the HTTP response. The calling style changes too: raw methods don't take named arguments, but a single array with the usual camelCase keys, such as `'maxTokens'`.

```php
$response = $client->messages->raw->create([
    'model' => 'claude-opus-5-6',
    'maxTokens' => 1024,
    'messages' => [['role' => 'user', 'content' => 'Hello']],
]);

$message = $response->parse();
```

You don't lose the typed result by doing this. Calling `parse()` on the response gives you the normal result of the `create()` call.